Ten times the Pro plan's usage every week is what $200 a month, the price on the web, buys on one of Anthropic's Claude plans, though additional usage limits may apply. The multiple is measured weekly and uses Pro as the baseline. That plan is Ultra, which went by the name Max 20x until Anthropic announced its renaming on October 30, 2026.